To start Claude Desktop Code sessions from the same place repeatedly, a user can save a folder, an SSH host, a cloud environment or a Remote Control machine and select it for a new session. Every folder carries its own worktree and branch setting. An existing session's starting point is stored with "Save as environment" at its top. These saved starting points are called environments; they arrived in v2.42304.0 on 2026-10-15, outside third-party deployments at that time.